**Q: I'm new to this, so tell me if I've misread it. In Anthropic's Statement Auditor managed-agent template, the orchestrating part can look things up through a connector, but it can't change anything through that connector and it never handles the untrusted statements?**

You've read it correctly. The Statement Auditor template in anthropics/financial-services splits its audit of LP statements into three isolated tiers, and the one you mean is `reconciler` / Orchestrator. That tier does not touch untrusted documents; only `statement-reader` does.

Its tools are `Read`, `Grep`, `Glob` and `Agent`, a list that includes neither `Write` nor `Edit`. Its connector is `nav`, which is read-only. It is also the only tier with a connector, since `statement-reader` and `flagger` have none.